**Q: Which methods work on Zoom's `/marketplace/app/event_subscription` path, the one with no ID on the end?**

Three, according to the Zoom Marketplace API reference in the Zoom plugin from Anthropic's knowledge-work-plugins repository. POST creates an event subscription, with the operation ID `createEventSubscription`. GET gets a user or account event subscription, with the ID `getUserEventSubscriptions`. DELETE unsubscribes an app event subscription, with the ID `unSubscribeEventSubscription`. Note that this DELETE is the unsubscribe operation. The operation that deletes an event subscription, `deleteEventSubscription`, is a DELETE on a different path, `/marketplace/app/event_subscription/{eventSubscriptionId}`. All of these operations carry the App tag.